**How long a safety scanning copy of an image or video lasts**

Two weeks is the typical window within which Anthropic deletes the temporary copy that it may hold of certain images and videos for safety scanning, though safety or legal reasons can extend it. Removing the Claude chat or session has no effect on this copy. Separately, files you send get a temporary encrypted copy as they pass through Anthropic's servers. Both practices are part of file transfers with connectors, the beta feature for moving files between Claude and connected apps.